Fields on `user.define_outcome`, the Claude Managed Agents (beta) event that sets a session's target result, are `description`, `rubric` and `max_iterations`. The `description` states the task. The `rubric` supplies the markdown scoring criteria and is required. The `max_iterations` value is optional, defaults to 3 and has a maximum of 20.

```json
{
  "type": "user.define_outcome",
  "description": "Build a DCF model for Costco in .xlsx",
  "rubric": { "type": "file", "file_id": "file_01..." },
  "max_iterations": 5
}
```